**If `CLAUDE_CODE_SESSION_ACCESS_TOKEN` passes verification, I know Claude itself made the call, right?**

That goes further than the token does. In a Claude Code self-hosted environment (public beta on Team and Enterprise plans), a valid session token shows that Anthropic issued it for one specific session in one specific environment. It also shows how the session was created: by a user in your organization, or by your organization's service identity, which is how Claude Tag channel sessions start.

What it leaves open is which process on the runner host is presenting it. The value lives in an environment variable inside the session, so any code Claude runs, and any tool or MCP server the session starts, can read it and send it to you.